**Q: Who does a managed agent actually run as? Do I need to pick an identity when I create it?**

Picking one is optional. Create Agent (`POST /v1/agents`) in the Claude API's Managed Agents beta has an `execution_identity` parameter that sets the execution principal, meaning the identity under which runs of the agent execute. The default is the Anthropic-managed service account, which carries no identifier.

Three kinds of request store that default: leaving the parameter out, sending null, or naming it explicitly:

```json
{
  "name": "Summarizer",
  "model": "claude-opus-5-5",
  "execution_identity": {"type": "service_account"}
}
```

The alternative is an AWS IAM role, set with `type: "aws_role"` and the role's ARN in `role_arn`.